A furniture designer is weighing whether to register her new chair drawings, and she raises an objection: a record kept by one company is only as believable as that company. Why should anyone take its word years from now?

spArxx.io, a timestamping connector listed in the Claude marketplace, answers by pointing to a public chain. Every spArxx.io timestamp anchors to the Polygon blockchain. The company says the timestamp is "independently verifiable forever after", with "no trust in spArxx.io required beyond the public chain itself."

By spArxx.io's account, what the designer would be relying on is Polygon, not the company's own assurance. For checking from within a conversation, the connector also lets an AI verify blockchain anchors and retrieve receipts, so she can ask for that without switching apps.